**I assume `--new-deal` in the corporate-legal plugin reruns the whole setup interview across every practice area. Correct?**

No. In the corporate-legal plugin of Anthropic's claude-for-legal repository, the `--new-deal` flag of the cold-start-interview skill belongs to the M&A module only. It is used when a live deal starts, and it runs a lighter interview that covers nothing but deal-specific context:

```
/corporate-legal:cold-start-interview --new-deal
```

The house approach, meaning your standing way of handling deals, stays as it is set in the plugin config, so the per-deal interview does not ask you for it again.